A contract-summarizing tool lets users upload a file and ask follow-up questions, usually only two or three. The developer wonders whether paying extra to keep the file ready for reuse is worthwhile at such low volume.

Claude API prompt caching charges a premium to write a prefix and a reduced price to read it, and the read price differs by model. For a model whose reads cost about 0.1× base input, the math by TTL (entry lifetime) is:

- **5-minute TTL:** two requests break even, at 1.25× + 0.1× = 1.35× versus 2× uncached.
- **1-hour TTL:** at least three requests are needed, at 2× + 0.2× = 2.2× versus 3× uncached.

Two quick questions therefore justify the 5-minute option. On models with cheaper reads, such as 0.05× on Claude Sonnet 5.6 or 0.025× on Claude Fable 5.2, the figures shift proportionally, so the developer should substitute the actual rate.